**File copying on Kubernetes and existing sessions**

File copying, which moves files in and out of agent sandboxes on a self-hosted Claude Managed Agents server, doesn't reach sessions that already have a sandbox at the time it's turned on for Kubernetes. Setting `sandbox.files.enabled` to `true` and upgrading the sandbox chart leaves those sessions without copying. Start a new session to use it. Copying is part of the Files API, which is in preview on self-hosted servers.